# Code review: indexing connector usage rows by RBAC group

A Python script reads the parsed JSON from the Claude API's Get Connector Usage endpoint (`GET /v1/organizations/analytics/connectors`, available on a Claude Enterprise plan with a `read:analytics` key). The request used `group_by[]=rbac_group_id` to split usage by role-based access control group. The submitted code:

```python
by_group = {}
for row in body["data"]:
    key = row["rbac_group_name"]
    by_group.setdefault(key, []).append((row["connector_name"], row["user_id"]))
```

**Wrong key.** `rbac_group_name` is a resolved display name, supplied next to the id when name resolution is available. It is null for a deleted group or a name that could not be resolved, so several groups could merge under `None`. The stable key is `rbac_group_id`, the tagged `rbac_group_...` identifier, spelled as in the spend-limits API. It exists here because the request grouped by it.

**Missing field.** `row["user_id"]` raises `KeyError`. The tagged `user_...` identifier is returned only for requests that group by `user_id`, and this one did not. Drop it or add that grouping.

**Incomplete results.** The response has a second top-level field beside the `data` array: `next_page`, an opaque cursor. Until it comes back null, more rows are waiting, and the script never looks.

The revised version:

```python
by_group = {}
for row in body["data"]:
    group_id = row["rbac_group_id"]
    entry = by_group.setdefault(
        group_id,
        {"label": row.get("rbac_group_name") or group_id, "connectors": []},
    )
    entry["connectors"].append(row["connector_name"])

has_more = body["next_page"] is not None
```

The display name now serves only as a label and falls back to the id. The caller fetches further pages while `has_more` is true.